**How `groups` shapes each developer's upstream order**

`groups` filters the ordered list of upstreams (inference destinations) in the Claude apps gateway, on Claude Code v2.1.314 or later across all replicas. Take three upstreams listed as `bedrock-payments` with `groups: [payments-eng]`, `bedrock-search` with `groups: [search-eng]`, and `bedrock-shared` with no list. Requests begin at the first name below and advance on failover:

- `payments-eng`: `bedrock-payments`, then `bedrock-shared`
- `search-eng`: `bedrock-search`, then `bedrock-shared`
- both groups: `bedrock-payments`, `bedrock-search`, `bedrock-shared`
- neither group: `bedrock-shared` only